An add to a Claude Enterprise group can be rejected even though the person is a valid organization member and the key has `write:rbac_groups`. Check first whether the person already appears in the group's member list. Then check whether the group was provisioned by your identity provider (`source_type: "scim"`), in which case the membership change has to be made there. Either condition makes the Admin API's add-member request, `POST /v1/organizations/rbac_groups/{rbac_group_id}/members`, return 400.